**`aws_access_key`, `aws_secret_key` and their TypeScript counterparts**

`aws_access_key` and `aws_secret_key` pass AWS keys directly to the Python `AnthropicBedrock` client for Claude on Amazon Bedrock. TypeScript spells them `awsAccessKey` and `awsSecretKey`. With temporary credentials, add `aws_session_token` in Python or `awsSessionToken` in TypeScript.

```python
from anthropic import AnthropicBedrock

client = AnthropicBedrock(
    aws_access_key="<access key>",
    aws_secret_key="<secret key>",
    aws_session_token="<session_token>",
    aws_region="us-west-2",
)
```

Passing keys is optional. The alternative is the default AWS credential providers, for example `~/.aws/credentials` or the `AWS_ACCESS_KEY_ID` and `AWS_SECRET_ACCESS_KEY` environment variables.